Claude for Teachers is Anthropic's offering for educators who work in US K-12 schools and districts. Verified educators pay nothing for it through July 30, 2028. That free period applies in both sign-up paths: a teacher who joins individually and a school or district that creates an organization covering all its staff. Eligibility extends beyond classroom teachers to instructional coaches, specialists, interventionists, librarians, counselors, and other certificated staff.